**Q: I'd like my Managed Agents agent to call the Claude API on its own, so I was going to hand it our Developer API key. Any downside with async tools?**

There is a serious one: the agent's script could approve itself. In Claude Managed Agents (beta, header `managed-agents-2026-04-01`), async tools have the agent call its tools from scripts, and a script can act with any credential that its calls can use. A script whose calls can use a Developer API key or a Claude API access token can confirm its own call, so a pending confirmation no longer depends on you. Don't give the agent either kind of credential.